`anthropic.ContentBlockDeltaEvent` is the streaming event variant to match when printing text as it arrives in the Anthropic Go SDK. A type switch on `event.AsAny()` identifies it. Its `Delta` field needs a second type switch, on `Delta.AsAny()`, and the `anthropic.TextDelta` case exposes the new text in `.Text`.

```go
for stream.Next() {
	event := stream.Current()
	switch eventVariant := event.AsAny().(type) {
	case anthropic.ContentBlockDeltaEvent:
		switch deltaVariant := eventVariant.Delta.AsAny().(type) {
		case anthropic.TextDelta:
			print(deltaVariant.Text)
		}
	}
}
```